`thinking.types.disabled` is an entry in each model's `capabilities` object in the Claude Models API. It reports whether the model accepts the setting that turns thinking off:

```
thinking: {type: "disabled"}
```

Its `supported` value is `false` when the model rejects `"disabled"` with a 400 error. On a model that doesn't support thinking, the value is `true`. A `true` value is not a guarantee, because the API can reject a `"disabled"` request on other grounds, such as an effort level that the model doesn't allow with thinking off.